**We added a few products only recently, so there's barely any sales history for them. Am I right that Anthropic's restock skill won't just make up numbers to fill the gap?**

That matches its instructions. The restock skill in Anthropic's Small Business plugin tells Claude not to invent a sales velocity (the rate at which an item sells), a lead time or a stockout date. Where there is too little history, Claude is told to report that by SKU, the identifier for an individual product.

For your newer products, the skill therefore calls for a note against each affected SKU saying the history is too thin, in place of a made-up selling rate or run-out date.